**Vaults, gateway, policies, risk detection: which one does what?**

*New to self-hosted Claude Managed Agents and these four all sound like the same security feature to me.*

They handle different jobs, and you can use them together.

- **Permission policies** decide each tool call before it runs.
- **Credential vaults** keep credentials out of the agent's prompt and sandbox.
- The **egress gateway** limits the hosts that sandboxes can reach.
- **Risk detection** has Claude review your agents' sessions every day and report risky behavior.

The first three set limits on what an agent can call, see, and reach. Risk detection examines what the agent did in its sessions, including actions that a permission policy allowed, such as sending a customer list to an outside address because a ticket said to.